**Q: I assumed any API key from our org would work for the cost_report endpoint. How do I authenticate, and does the key type matter?**

It matters. The legacy Claude Enterprise cost report, `GET /v1/organizations/analytics/cost_report`, requires an API key that has the `read:analytics` scope, and it is available to organizations on a Claude Enterprise plan. Check both conditions before you debug anything else.

You can send the key as a bearer token in the `Authorization` header, as in this curl call:

```bash
curl -G https://api.anthropic.com/v1/organizations/analytics/cost_report \
    -H 'anthropic-version: 2026-10-21' \
    -H "Authorization: Bearer $ANTHROPIC_API_KEY" \
    -d 'starting_at=2026-09-01T00:00:00Z'
```

The double quotes around that header let the shell substitute the value of `$ANTHROPIC_API_KEY`. For new integrations, Anthropic directs you to `GET /v1/organizations/analytics/cost` in the Usage and Cost Analytics API.